**Q: My agent-sdk-workshop breakout starts without errors, so I'm calling it done. Anything else worth checking before attendees get it?**

A clean start isn't a full test. For a new breakout (a use-case agent in Anthropic's agent-sdk-workshop repository), launch it, using your breakout's name in place of `my-agent`:

```bash
./workshop breakout my-agent
```

Run through all the test prompts in your README and confirm that the starting config works. Then follow your README's own "what to tinker with" suggestions, the specific changes you tell attendees to try, and see whether they make the agent better. If you can't improve on the starting config yourself, attendees can't either. Keep iterating until there is a clear path from okay output to good output.